An accountant who writes small scripts tries to add up token quantities from a balance export and finds that the arithmetic fails. The `tres-asset-balance-validation` skill in the TRES Finance plugin for Claude Code notes a likely cause. In its TRES GraphQL query for wallets and balances, `amount` is returned as a string, not a number, so it must be converted with `float()` before any arithmetic. The query is:

```graphql
query {
  internalAccount {
    results {
      id
      name
      identifier
      isExchange
      platforms
      balances {
        amount
        asset {
          symbol
          contract { identifier }
        }
        fiatValue { value unitPrice fiatCurrency }
      }
    }
  }
}
```

Each wallet comes back with its identifiers, exchange flag and platforms. Each balance carries an amount, the asset's symbol and contract identifier, and a fiat value, unit price and currency.